**I set `--scm-connector-host` on my Claude Code self-hosted orchestrator and it just retries forever. Did I misconfigure something?**

No. The SCM connector isn't available, so every `--scm-connector-*` flag of `claude self-hosted-runner orchestrator` should stay unset. With `--scm-connector-host` set, the connection never opens, and the orchestrator, the optional autoscaling process that starts runners, keeps trying again. Each attempt sends the orchestrator's existing environment secret, and the retries use exponential backoff capped at 30 seconds plus jitter.

Your sessions aren't blocked by this: runners still start as sessions queue. Remove the connector flags from the orchestrator's command line. Self-hosted environments are in public beta on Team and Enterprise plans.